**Q: I edited an earlier message in a conversation and resent it to the Claude beta Messages API with the old thinking blocks, and now I get a 400. What happened?**

A thinking block in `messages` probably failed the conversation check. A block fails when it was created in a different conversation, or when the messages before it have changed since it was produced. Editing an earlier turn triggers the second case.

The outcome is set by `BetaThinkingPrefixMismatchBehavior`, which has two values. `"error"` is the default and fails the request with a 400 error. `"drop_block"` removes the failing blocks and lets the request proceed. The cost of `"drop_block"` is that the model no longer sees the reasoning in the dropped blocks.